Naming a Claude model and tracking its lifespan are separate concerns, and Claude Platform documents them separately. When the concern is lifespan, meaning where a model such as Claude Sonnet 5 stands in its lifecycle and what has been committed about its retirement, the page to read is "Model deprecations". When it is naming, meaning the workings of IDs, aliases, and pinned snapshots, the right page is "Model IDs and versioning".